A developer is designing a helper for her company's own editing software. She cannot see how a general model could respond sensibly to a one-line request about a project it has never seen.

The Bubble AI Agent shows one design, described in the Claude customer case study on Bubble, a no-code app development platform. The agent is a chat window inside the Bubble editor. Users type what they want, either a question about how Bubble works or a request to add a feature. On the backend, Bubble enriches each message with context about the user's app: its elements, data schemas and logic. Claude also receives extensive instructions about Bubble's visual development language, along with a set of Bubble-specific tools for modifying apps. The short typed request therefore reaches Claude together with app context, instructions and tools.